**Background compaction through `bedrock-runtime`: where does the beta go?**

*We call Claude on Amazon Bedrock with `bedrock-runtime`, and another team uses Microsoft Foundry. I assumed background summaries were Claude API only.*

Both teams can use it. Background compaction, where a conversation summary is generated while the chat continues, is enabled by the beta `compact-2026-09-04`. With `bedrock-runtime`, access is through the InvokeModel API, and the beta belongs in the request body.

The feature has beta status everywhere it is offered: the Claude API, Amazon Bedrock, Amazon Bedrock `bedrock-runtime`, Claude Platform on AWS, Claude Models on Google Cloud (Google managed) and Microsoft Foundry. In Anthropic's Python SDK, the Claude API call takes it as `betas=["compact-2026-09-04"]` on `client.beta.messages.create`. Model coverage is not identical on every platform, so confirm that yours carries the model you want.